One original attempt plus at most two retries is what a Claude SDK client gives a failing request unless it is configured otherwise. An application that runs its own retry loop can disable the SDK's by setting the count to `0`, and one that wants more attempts can raise it. The client setting is `max_retries`, spelled `.max_retries()` in Rust, `option.WithMaxRetries()` in Go, `MaxRetries` in C#, `.maxRetries()` in Java, and `maxRetries` in PHP and TypeScript.